Where does an `outcome_id` first come from in Claude Managed Agents (beta)? It arrives, along with a `processed_at` timestamp, in the echo of the event that initiated the outcome. The developer sends a description of the result, a rubric for the grader and an optional iteration limit, and the session echoes the event back when it is received. That initiating event has the type `user.define_outcome`:

```json
{"type": "user.define_outcome", "description": "Build a DCF model for Costco in .xlsx", "rubric": {"type": "file", "file_id": "file_01..."}, "max_iterations": 5}
```